**A parser that breaks when Claude finishes normally**

Code that looks up a nested key on every response can pass tests on paused output and fail once the turn ends at `end_turn` or stops at `tool_use`. At such stops, `stop_details` holds no `resumption` field at all. This is expected in Resumable Messages, the beta Claude API feature (`resumption-2026-10-08`) that spreads one assistant turn over several requests. A Python client working on the parsed JSON body can treat the missing field as "no token":

```python
details = body.get("stop_details") or {}
resumption = details.get("resumption") or {}
can_resume = resumption.get("type") == "available"
```